**Getting a token for the Claude platform's federation issuer endpoints**

Before creating, listing, getting, updating or archiving a federation issuer through the Claude platform's beta organization API, a caller needs an OAuth access token scoped to `org:admin`, since an Admin API key will not be accepted. Two routes lead to such a token. It can come from a workload identity federation rule, often shortened to a WIF rule, or it can come from logging in with the `ant` command and requesting the scope:

```
ant auth login --scope org:admin
```